**Q: I get that routing with Claude means classifying a request first. Is the payoff just swapping prompts, or can the branches differ more than that?**

Prompts are one benefit, and the branches can differ further. A routing workflow categorizes user input and sends it to a specialized pipeline, which helps in two ways.

Output quality improves because each category gets prompts designed for that specific use case. In a video script tool, an educational topic gets a prompt built around clear explanation, and an entertainment topic gets one built around hooks and trendy language.

Routing also allows specialized tools. Different categories can use different APIs, databases or processing steps, so two pipelines in the same application don't have to share the same machinery.